**Q: My understanding is that Keel just scores the strategies I come up with and doesn't tell me what to invest in. Is that a fair reading?**

That reading is right. Keel's listing in the Claude marketplace puts it this way: "Keel measures the strategies you design. It does not give investment advice or recommendations, and backtest results do not predict future returns." Keel is a plugin that lets Claude build strategies for Hyperliquid crypto perpetual futures (perps) and backtest them on real Hyperliquid history, including fees and slippage. A strong backtest shows how a design would have done on past data. Keel does not present that result as a forecast or as a recommendation.